**Q: I figured Claude Code loads my entire repository into memory when it starts. Ours is huge, so how could that possibly work?**

It doesn't need to load everything. Claude Code works within a context window, which you can think of as Claude's working memory. That window holds a lot, but it can't hold everything at once. This is where Claude Code's agentic side comes in: it finds strategic ways to locate answers inside your codebase without pulling the whole thing into context. So when you ask about a bug or a feature in a large project, Claude Code goes looking for the answer rather than loading the full repository first.